Marcus, a field engineer, starts saving his Claude data to a zip file before handing back his old laptop. Partway through, the process quits, and no file was saved.

Claude Desktop on third-party (3P) gives him a simple first step when an export stops before it finishes: click **Try again**. If the export stops a second time, he asks his administrator to copy his data. In a copy, the administrator moves his application-data directory and related folders to the same paths on the new device. That route is available on devices that get their configuration from MDM or the Enterprise Admin Console, and it needs the same platform, OS user name, and home-directory path on both.

His data stays on the old laptop, so Marcus should keep that laptop until the move is finished.